A 9.2-point gap on DRACO research tasks separates two ways of speeding up one Claude Opus 5.5 agent on the Claude API. The higher score belonged to `medium` effort with a sentence saying time matters and a clock of elapsed seconds. The lower one came from the option that saved more time and money: its typical task took 84% less time than plain `medium`, and it scored 13.3 points beneath it. That faster, cheaper and less accurate option was `low` effort.